**Worked example: adding an HTTPS upstream to an MCP Tunnels Helm release**

A team runs MCP Tunnels (private beta) on Kubernetes so that Claude can reach its internal MCP servers. A new server listens on `https://`, and the team wants the MCP Gateway, the Anthropic-provided component that routes requests to upstream servers, to use a CA bundle for it.

**Gateway settings.** Everything under `gateway.config.*` in the values file passes through to the gateway's config file. The fields most often adjusted are `upstream.allowed_ips`, `log_level`, and, for `https://` routes, `upstream.tls`. The team adds its route under `gateway.config.routes` and sets `upstream.tls.ca_file` under `gateway.config` to the bundle's path. Its other settings look like this:

```yaml
gateway:
  config:
    log_level: info
    upstream:
      allowed_ips:
        - 10.0.0.0/8
```

**The CA bundle.** A file that the config references has to be mounted. The team declares it in `gateway.extraVolumes` and mounts it with `gateway.extraVolumeMounts`.

**Egress.** This release has the optional `networkPolicy.enabled: true`, which limits the tunnel pod's outbound traffic and needs a CNI that supports NetworkPolicy. The team therefore adds the new server to `networkPolicy.mcpServers`, which accepts pod label selectors or CIDR ranges. The rules for cloudflared, Cloudflare's tunnel agent, to reach Cloudflare's edge come with the policy and need no edit.

**Applying the change.** No Tunnels API token is involved, since the setup Job runs on an upgrade only when `api.token` is supplied:

```shell
helm upgrade mcp-tunnel \
  oci://us-docker.pkg.dev/anthropic-public-registry/charts/mcp-tunnel \
  --version 0.1.0 \
  -n mcp-tunnel \
  -f values.yaml
```